How can code tell, every time, that the Claude Messages API stopped after trying to summarize a conversation? This question arises with beta threshold compaction (the `compact_20260112` edit, header `compact-2026-01-12`) when `pause_after_compaction` is `true`. Stop reasons give an incomplete answer. An ordinary pause reports `compaction` and returns nothing except the block that carries the summary, while a pause in which safeguards blocked the summary reports `refusal`. Python code written as `if response.stop_reason == "compaction":` handles the first kind only. What both kinds share is a `compaction` block in the response, and that block is the thing to look for.